**Max breakout rooms per Zoom meeting? We're planning an event with about 800 people.**

It depends on the account type. The Zoom plugin's breakout rooms reference (partner-built, in anthropics/knowledge-work-plugins) lists two tiers of capacity:

| Account Type | Max Rooms | Max Participants |
|---|---|---|
| Standard | 50 rooms | 500 total |
| Large Meeting Add-on | 100 rooms | 1,000 total |

The participant figures are totals, not per-room numbers. An event with 800 people is above the Standard account's 500 but within the 1,000 allowed with the Large Meeting Add-on, which also doubles the room limit from 50 to 100.